A theater production manager runs her crew meetings in Zoom and spends her evenings planning set changes with Claude. She wonders whether the shared drawing boards her crew uses in Zoom could be made and organized from the same chat where she does her planning.

Zoom Whiteboard for Claude addresses this. It is a plugin listed in the Claude marketplace, and its purpose is to let users "Create and manage AI-powered whiteboards in Zoom directly from Claude." Both verbs matter to her: the plugin covers making new whiteboards and handling ones that already exist, and the work starts inside Claude. To set it up, she opens the plugin's marketplace page and chooses Add to Claude, which opens in a new tab.